**Precedent Transactions and Valuation Reconciliation**

Precedent Transactions and Valuation Reconciliation are two parts of the report structure in the Task 5 reference of Anthropic's initiating-coverage skill (anthropics/financial-services repository). Precedent Transactions is included if applicable and covers transaction relevance, control premium analysis and a value per share. Valuation Reconciliation explains how the methods are weighted, and the file's example is DCF (discounted cash flow) 50%, comps (comparable companies) 40% and precedent 10%. It also shows the weighted average calculation, a low/base/high valuation range and the final price target.